Accounting for an auto-resumed turn in the Anthropic Ruby SDK depends on how many models served it. The beta `BetaAutoResumeMiddleware` continues turns that stop early, and with a single model the response's `usage` already adds up the entire turn. With two or more models, that field reflects just the final one. The figures for every model involved are then found in `usage.iterations`.